Supply-chain integrity is an open discussion topic of the Model Context Protocol (MCP) Security Interest Group, and it has no champion assigned. The question under discussion is where it belongs: in the protocol, in the registry, or in a companion standard. In the group's scope, supply chain and provenance covers the integrity of locally executed server binaries and packages and how clients can verify what they spawn.